Inside a class derived from `Anthropic::BaseModel`, each line declares one parameter of a tool for the beta tool runner in the Claude API's Ruby SDK. A line begins with `required` or `optional`, followed by the field's symbol, its type and a `doc:` description. Types include `String` and `Integer`, and `Anthropic::InputSchema::EnumOf[...]` lists a fixed set of allowed values. The finished class is passed to `input_schema` in an `Anthropic::BaseTool` subclass.

```ruby
class GetWeatherInput < Anthropic::BaseModel
  required :location, String, doc: "The city and state, e.g. San Francisco, CA"
  optional :unit, Anthropic::InputSchema::EnumOf["celsius", "fahrenheit"],
           doc: "Temperature unit"
end
```